For months, a Python script at a trade magazine turned press releases into tidy company profiles using the SDK's parse helper. Then an editor asked for Claude to look up each company online first, and some profiles began to come from the wrong part of the response.

The cause is which block gets read. In the Claude Python and TypeScript SDKs, the parse helpers for structured outputs read the first `text` block. That suits a plain request. With a server tool such as web search, an earlier block can contain text or JSON that Claude wrote around the tool call, while the schema-shaped answer is in the last `text` block.

Requests that pair JSON outputs (`output_config.format`) with server tools should therefore call `client.messages.create()`. The script then picks the last `text` block itself and parses it, after checking the stop reason in case the response ended early.